A dashboard that sorts an organization's or workspace's rate limits by group type has to look one level deeper on API version `2026-10-21` of Anthropic's Admin API. Responses from listing rate limits, and from setting a workspace's limits, silently omit the old top-level `group_type`. Filtering a request with the `group_type` query parameter is untouched by this version. For the value in a response, read `group.type`.